**Seeing which versions an agent has**

Before pinning a Claude Managed Agents (beta) session to a particular agent version, a developer may need to see which versions exist. The SDK nests them as a resource below agents, and listing is the one operation that resource supports. Fetching an individual version through it is not offered. Go code calls `Agents.Versions.List`, while Python and TypeScript code calls `agents.versions.list`.

```go
// Go
client.Beta.Agents.Versions.List
```

```python
# Python
client.beta.agents.versions.list
```